A moving company's internal tool lets dispatchers pick which model plans a crew's day. The developer is filling the dropdown by hand and wants only IDs that work for agent sessions.

Claude Managed Agents (beta, header `managed-agents-2026-04-01`) supports these models from the Opus, Sonnet, and Haiku families:

- **Opus:** `claude-opus-5-6`, `claude-opus-5-5`, `claude-opus-5`, `claude-opus-4-8`, `claude-opus-4-7`, `claude-opus-4-6`, `claude-opus-4-5-20251101`
- **Sonnet:** `claude-sonnet-5-6`, `claude-sonnet-5-5`, `claude-sonnet-5`, `claude-sonnet-4-6`
- **Haiku:** `claude-haiku-5-5`, `claude-haiku-4-5-20251001`

Two of the thirteen IDs end in a date, `claude-opus-4-5-20251101` and `claude-haiku-4-5-20251001`, so the dropdown should copy those with the suffix intact. The rest have no date. Managed Agents also supports Fable and Mythos models, which the developer can add as further groups.